Renewal on Helm or Docker Compose is what keeps a Claude Enterprise MCP tunnel marked "This is a beta tunnel" usable until its replacement is ready. The tunnel's server certificate expires after 90 days, so confirm that the renewal for the install's platform runs. The other event to prepare for in this period is a leaked token or key, which is handled with the response procedure for a research preview tunnel.